Dashboards, funnels, journeys and metrics each have a matching pair of tools that Claude can call: `build_dashboard` and `compute_dashboard`, `build_funnel` and `compute_funnel`, `build_journey` and `compute_journey`, and `build_metric` and `compute_metric`. Two further build tools, `build_multi_metric` and `build_segment`, complete the group. Together these are the build and compute tools of the Fullstory connector on the Claude marketplace.